# Glossary: terms for Anthropic-provided tools on Claude Platform

**Server tool.** A tool that Anthropic supplies and also executes on its own infrastructure. Web search and code execution belong in this group.

**Client tool.** A tool whose schema comes from Anthropic but whose calls your application carries out. Server tools, client tools and the tools you define yourself all share one `tools` array in a Claude API request.

**Dated type.** The `_YYYYMMDD` ending found on most Anthropic tool `type` strings, as in `bash_20250124`. A change in behavior, schema or model support produces a new date. Earlier versions stay available, which keeps existing integrations working. The models that accept a tool differ from tool to tool and from version to version, and a program can ask the Models API whether a model accepts web search or code execution.

**Undated alias.** A `type` without a date that resolves to the latest dated version. Tool search accepts two: `tool_search_tool_regex` and `tool_search_tool_bm25`.

**Variant.** One of several options released side by side. `tool_search_tool_regex_20251119` and `tool_search_tool_bm25_20251119` are two search algorithms that shipped together, and neither one replaces the other.

**Beta header.** A value sent in the `anthropic-beta` header. Two server tools depend on one. The advisor tool, `advisor_20260301`, takes `advisor-tool-2026-03-01`. The MCP connector takes `mcp-client-2026-11-21`, `mcp-client-2026-09-15` or `mcp-client-2025-11-20`, according to what your platform accepts.

**`mcp_toolset`.** The `type` of the MCP connector. It has no date suffix because the `anthropic-beta` header carries its version.